**Q: A failed Claude account migration lists only `migration_blocked_redacted`. Can I decode that? I've also seen `already_member_of_target` and wondered whether it means something broke.**

`migration_blocked_redacted` can't be mapped to one cause, because it stands in for every reason that is not shared with the organization. `already_member_of_target` means the migration already happened.

Both values come from `failure_reasons` on the Compliance API's `account_migration_failed` activity, which `GET /v1/compliance/activities` returns when a personal account's migration into the organization did not complete. Three other values describe the migration process: `already_migrating` means another migration of the same account is in progress, `migration_failed` means an error stopped the migration, and `anthropic_staff_action` means Anthropic staff stopped it.